**Keeping matters separate during post-closing work**

Files from another matter are off limits to Claude unless the `Cross-matter context` setting is `on`. Whether matters come into play at all depends on `## Matter workspaces` in the practice-level CLAUDE.md. In-house users have workspaces disabled by default and work from practice-level context. With workspaces enabled and no active matter, Claude is instructed to ask: "Which matter is this for? Run `/corporate-legal:matter-workspace switch <slug>` or say `practice-level`." These instructions come from `integration-management`, a skill in the corporate-legal plugin of Anthropic's claude-for-legal repository.